An HR reviewer checking a first-week plan from Claude needs to see which items remain open, which files were used, and what was assumed. With those visible, the reviewer can open each cited file to verify dates, names and systems, and can ask the hiring manager about every item flagged "to confirm." Flagging unconfirmed items, naming the files, and closing with a list of assumptions are all written into `/first-week-plan`, the sample skill (a reusable set of task instructions) from Claude Academy's HR tutorial.